Tomasz is building an agent that handles customer requests one after another, and he hesitates to drop anything from the transcript in case it matters later.

For sequential work like this, little of a finished item needs to stay. Anthropic's Claude Cookbook tutorial on context compaction (November 24, 2025) makes the point with support tickets: once a ticket is done, a brief completion summary is enough, for example that it was resolved, its category and its priority. The full classification result, the knowledge base search and the complete drafted response should be discarded.

Automatic context compaction does this trimming. When token usage exceeds a threshold, a summary prompt is injected as a user turn, the history is cleared, and the task continues from the summary alone. Tomasz enables it with `compaction_control={"enabled": True}` on `client.beta.messages.tool_runner` in the Anthropic Python SDK (0.74.1 or later). Opus 4.6 users should prefer server-side compaction.